# Decision Guide: Outside Material in the doc-coauthoring Skill

During Context Gathering, the first stage of Anthropic's doc-coauthoring skill (`skills/doc-coauthoring/SKILL.md` in anthropics/skills), users often refer to material that lives outside the chat. The skill gives Claude a rule for each case. An integration here means a connection to a tool such as Slack, Teams, Google Drive, SharePoint or another MCP server.

**Has the user provided a template or mentioned a doc type?** Claude asks whether they have a template document to share. A link to a shared document is fetched with the appropriate integration, and a provided file is read.

**Is the user editing an existing shared document?** Claude reads its current state through the appropriate integration and checks for images without alt-text, the descriptive text attached to an image. Where such images exist, Claude explains that it won't be able to see them when others use Claude to understand the doc, and asks whether the user wants alt-text generated. If so, the user is asked to paste each image into the chat.

**Are integrations available?** Claude mentions that they can pull in context directly. When none are detected and the user is in Claude.ai or the Claude app, Claude suggests enabling connectors in Claude settings.

**Has the user mentioned a team channel or shared document?** With integrations, Claude says that the content will be read now and then reads it. Without them, it explains the lack of access and suggests enabling connectors or pasting the relevant content directly.

**Has the user named an unknown entity or project?** Claude asks whether connected tools should be searched to learn more, and it waits for the user's confirmation before searching.